**Controlling whether Claude's state report carries file locations**

A file saved outside the download directory never has its location included in the state report, and neither does any file while path exposure is false. A driver can still let a location slip when a download breaks, by copying an exception's text, which can contain the path or URL. Use constant wording such as "download failed" for `error` in the `download_failed` state change. In the beta browser toolset for Python and TypeScript, the file policy option governing `path` is `expose_download_paths`, or `exposeDownloadPaths` in TypeScript.